Holding your own encryption key for Claude Platform data does not give you control over every item Anthropic retains. When Anthropic, in rare cases, keeps particular content past standard retention, the investigation must not depend on your key, so that content is re-encrypted outside it. Only the preserved content moves; the remainder stays under your customer-managed encryption key (CMEK). You can see the move on the Compliance API Activity Feed, where Access Transparency logs it under the event type `cmek_preserve`.